`user.message` is the plain event for conversational sessions in Claude Managed Agents (beta) and for agents that answer a stream of questions or requests, such as Q&A agents, support agents and solvers. These agents get no outcome (a rubric-graded revision loop) per answer. They also get no checker agents and no re-check loop in the client. The rule holds however much accuracy matters.